Each server behind an auto-repair diagnostics app loads its settings at startup and keeps them in memory, including whether declined Claude requests go to a second model. One long-running server missed a settings change, and its users saw empty answers for days while the logs stayed clean.

This is the failure that Claude Platform's guidance on fallback warns about. Fallback means sending a refused request to another model, and the best practice is to set it on the request. A shared flag or cached setting can drift and leave a request uncovered, and no error is raised. The refusal is quiet too: it has HTTP status 200 and `stop_reason` set to `refusal`.

The app should specify fallback where each Claude API request is built. Logging refusals and fallback-served responses, with an alert on the gap, exposes any request that still slips through.